The subscription object schema in the Zoom plugin's webhook subscriptions reference (in Anthropic's knowledge-work-plugins repository) describes a Zoom webhook subscription with three fields. `notification_endpoint_url` is a string holding an HTTPS URL, `events` is an array of event type strings, and `secret_token` is a string used for signature verification.

```json
{
  "notification_endpoint_url": "string (HTTPS URL)",
  "events": ["array of event type strings"],
  "secret_token": "string (for signature verification)"
}
```